The GitHub push webhook makes Anthropic's directory check a plugin for new commits when the developer pushes, without waiting for the schedule on which the directory checks the tracked branch (the branch it watches for new versions). To add the webhook after submitting, open the plugin's **Settings** tab in the developer portal at claude.ai/directory/manage and select **Set up** under **Updates**. For an immediate check, open the plugin from **Submissions** and select **Check for new commits**.